`vertex-2023-10-16` is one of two values that a cURL request can give `anthropic_version` on Claude Models on Google Cloud (Google managed), which Google operates within Agent Platform. The other is API version `2026-10-21`. Either value travels as a field of the request body and not as a header:

```json
{
  "anthropic_version": "vertex-2023-10-16",
  "max_tokens": 1024,
  "messages": [{"role": "user", "content": "Hey Claude!"}]
}
```

The Anthropic SDK fills in `anthropic_version` without help from the developer, choosing the API version that it uses with the Claude API.